Legacy ZDR appears in the Claude Managed Agents (beta) data handling status as half of the only exception. ZDR stands for zero data retention, and Managed Agents is eligible for it solely when it is self-hosted, meaning sandboxes run on your own infrastructure, under Legacy ZDR. An environment configured as follows uses cloud sandboxes and is not ZDR eligible:

```python
environment = client.beta.environments.create(
    name="python-dev",
    config={
        "type": "cloud",
        "networking": {"type": "limited", "allow_package_managers": True},
    },
)
```

The example uses the Python SDK.